campaign-review belongs to AdWhispr Ads & Marketing Agent, a plugin in the Claude marketplace. Its listing says it reviews, manages and optimizes the user's own ad campaigns. The order is specific: it starts with real performance numbers, then moves to the budget, pause, resume and targeting changes that follow from them.